Before adding any new tool, Devendra, who looks after software for a five-person architecture studio, keeps a simple inventory of which outside service each tool talks to. A colleague has asked for a Claude plugin that keeps a shared memory across AI tools, and Devendra needs to fill in that column.

The plugin is XMemo, and its Claude marketplace listing names one connector among the included items. That connector is called Xmemo, written with a lowercase "m" unlike the plugin's name, and it connects to xmemo.dev. Devendra can therefore record xmemo.dev as the service the plugin's connector reaches. The connector ships alongside the plugin's skills, such as checkpoint and handoff-work, and its hooks, such as SessionStart and SessionEnd. XMemo's stated purpose is to give Claude a user-owned memory shared with the user's other AI tools.